**Turning `[ref_3]` into a click**

After `read_page` or `find` labels an element with a reference like `ref_3`, a later call can point to it directly:

```json
{ "target": { "type": "ref", "ref": "ref_3" } }
```

The alternative is a position in the viewport, given as `x` and `y` on the same object, so a handler must support both forms. This object is the `target` input of `left_click`, a member of Claude's browser use tool (`browser_toolset_20260801`). Neighboring members take simpler inputs: `url` for `navigate` and `text` for `type`.